An archived vault in Claude Managed Agents (beta) can no longer back new work. A vault holds an end user's credentials and is attached to a session through `vault_ids` at creation. Once `POST /v1/vaults/{id}/archive` has run, any future session referencing that vault fails. Sessions already running at that moment are not stopped and continue, although the vault's secrets are purged and credential archival takes effect in running sessions through periodic re-resolution, without a restart.